Version 2.0 is the minimum `ant` CLI release for one of Anthropic's self-hosted sandbox examples, and `brew install anthropics/tap/ant` installs the tool. Docker and `jq` must be available too. For credentials, a single `ant auth login` is enough, and a shell with `ANTHROPIC_API_KEY` exported works as the alternative. These are the requirements of the Docker demo in `managed-agents/self-hosted-sandboxes/docker` of the claude-quickstarts repository.